A teacher plan should name only what students actually find on their printed page, so an "on request" support or a planned organizer that the worksheet dropped must not appear. Anthropic's `k12-lesson-differentiation` skill has Claude go down each tier's finished science worksheet and list its tasks in printed order, by name only: the investigation and Claim / Evidence / Reasoning (CER) tasks with their scaffolds, add-ons unique to the tier, exit ticket, "If you finish early" anchor task, Reflect prompt. Every tier's cell is built from its own worksheet and never copied across. The result is the "Worksheet tasks" row, which Claude fills in last.